Every row of the eval set has to be present in the state file that feeds a hillclimb report on Claude Platform. So do the grading criteria applied to those rows and the list of variants, led by the baseline. In `state.json`, which the adapter produces and the renderer reads, the rows go in `examples` (type `Example[]`), the criteria in `metrics` (type `Metric[]`) and the variant list in `variants` (type `Variant[]`). These are the only top-level fields that the v2 schema marks as required.